**I assume that even with the Microsoft 365 connector I still have to upload my SharePoint files to Claude before it can read them. Correct?**

No, manual uploads are not needed. With the Microsoft 365 connector, which Anthropic announced on October 16, 2025, Claude can search and analyze documents across Microsoft SharePoint and OneDrive sites and libraries without the user uploading those files to Claude. Anthropic describes the range of documents as running from project specifications to strategic plans. Someone with a project specification stored in a SharePoint library, for instance, can ask Claude to find and analyze it through the connector.